The `update` skill of the productivity plugin in anthropics/knowledge-work-plugins finds gaps in workplace memory by decoding tasks. For each task, Claude attempts to decode every entity (people, projects, acronyms, tools, links) and tracks what is fully decoded versus what has gaps, as in the skill's example:

```
Task: "Send PSR to Todd re: Phoenix blockers"

Decode:
- PSR → ✓ Pipeline Status Report (in glossary)
- Todd → ✓ Todd Martinez (in people/)
- Phoenix → ? Not in memory
```

Unknown terms are presented to the user grouped as questions, and the answers go into people/, projects/ or glossary.md as appropriate.